Enterprise Frontier Safeguards (EFS), a beta program, has its own access route on two cloud platforms. Amazon Bedrock customers get EFS through AWS. Customers of Claude Models on Google Cloud (Google managed) get it through their Anthropic account team, and a company without an account team contacts the Anthropic sales team at https://claude.com/contact-sales.